# Who controls MCP servers in Claude Code

The Model Context Protocol (MCP) is an open source standard that connects Claude Code to tools, databases and APIs. Three parties influence what a server contributes to a session: its author, the person who configures it, and the organization.

**The author** decides what the server exposes. Alongside tools, a server can offer prompts, which Claude Code makes available as commands. Typing `/` shows them among the other commands. The author can also ask for a tool to skip tool search, the default mechanism that defers MCP tools until they are needed, by setting `"anthropic/alwaysLoad": true` in that tool's `_meta` object.

**The person configuring the server** can overrule that request through the `alwaysLoad` field, which is available on all server types. On Claude Code v2.1.287 or later, a value of `false` keeps all of the server's tools behind tool search, including those that the author marked:

```json
{
  "mcpServers": {
    "tickets": {
      "type": "http",
      "url": "https://mcp.example.com/mcp",
      "alwaysLoad": false
    }
  }
}
```

When the entry has no `alwaysLoad` field, the author-marked tools load upfront.

**The organization** uses managed MCP configuration for centralized control over which servers its users can connect to:

| Goal | Mechanism |
| :- | :- |
| Deploy a fixed server set | `managed-mcp.json` |
| Provide servers to every user | `managedMcpServers` |
| Restrict servers | `allowedMcpServers` and `deniedMcpServers` |

The two configuration levels answer different questions. Managed MCP configuration concerns which servers are reachable, while `alwaysLoad` concerns when a connected server's tools enter Claude's context.